**I host the Probe SDK's JS and WASM files myself. When I upgrade the package, I can leave those URLs pointing at the old files, right?**

That risks the mismatch that the Zoom plugin warns about. The probe-sdk skill reference in the partner-built Zoom plugin (GitHub repository anthropics/knowledge-work-plugins) advises: "Keep optional URLs/versioning aligned with package version to avoid JS/WASM mismatch." The optional URL keys for Zoom's Probe SDK are `PROBE_JS_URL`, which overrides the location of the probe runtime JS, and `PROBE_WASM_URL`, which overrides the location of the probe runtime WASM (WebAssembly) loader. When the package version changes, check that both URLs still point to files that match it.